`Anthropic()`, the client of the Anthropic Python SDK, works in a `with` statement. Used that way, it closes its HTTP client automatically when the block exits. Outside a `with` block, you can call the `.close()` method yourself, or leave it to the default behavior, which closes the underlying HTTP connections whenever the client is garbage collected.

```python
from anthropic import Anthropic

with Anthropic() as client:
    message = client.messages.create(
        model="claude-opus-5-6",
        max_tokens=1024,
        messages=[{"role": "user", "content": "Hello, Claude"}],
    )

# HTTP client is automatically closed
```